While testing a recipe assistant, Tomás sees Claude report a terse, cryptic failure that names no request and no cause, and then carry on with the conversation. His ingredient lookup function has no exception handling at all, and he had expected the run to stop.

This is how the Claude Agent SDK treats an uncaught exception in a custom tool handler, the function that runs when Claude calls the tool. The SDK's in-process MCP server intercepts the exception and turns it into an error result. That result holds the raw exception message and nothing more, with no context added. Claude sees the message, and the agent loop continues.

To give Claude something fuller, Tomás can catch the exception inside the handler and return his own text with `"is_error": True` in Python or `isError: true` in TypeScript.